A front-end developer asks Claude Code to download a package from a registry the team has never used. The request returns a 403 whose body starts with `request blocked: no rule allows host`, and she wonders whether the registry is rejecting her.

Her session runs behind the organization's self-hosted Agent Proxy, where bundles hold credentials and the domains that sessions are allowed to reach. One cause of this 403 is that the host isn't allowed in any bundle that applies to this session. If sessions should reach the registry, an administrator allows the host in a bundle and then checks where that bundle applies. The second step matters, since a host allowed in a bundle that doesn't apply to her session stays blocked for her.